A graduate student on a small stipend counts every monthly charge. She already pays for an app that tracks her spending, and before she links it to Claude she wants to know whether the link will add another line to her bills. The app is Copilot Money, and its connector for Claude adds no charge from Copilot Money: the connector is included with a Copilot Money subscription at no extra cost. The condition is that subscription, since the connector comes as part of it. As an existing subscriber, she can go to claude.com/marketplace/plugins/copilot-money, select "Add to Claude", and sign in through OAuth, the login standard the connector uses. After that, she can ask Claude things like which subscriptions renewed this week, with answers drawn from her own Copilot Money data.